**Getting an organization-wide key to act in a specific Claude workspace**

By default, the Anthropic Terraform provider handles a personal or service account key with organization scope as organization-level. To direct it into one workspace, name that workspace in the provider block. The key then acts there, and it can manage the organization resources that accept it too. Naming a workspace that the key can't use ends in an error. The argument is `workspace_id`:

```hcl
provider "anthropic" {
  organization_id = "00000000-0000-0000-0000-000000000000"
  workspace_id    = "wrkspc_00000000000000000000000"
}
```